Claude memory transfer lets a person move memory between Claude and other AI providers in either direction. Importing brings memories stored by another AI provider into Claude. Exporting produces a copy of Claude's memory that can serve as a backup or be carried over when migrating to another service. Imports are available on Free, Pro, Max, Ultra, Team, and Enterprise plans on the web and Claude Desktop, except for Enterprise organizations that use the legacy memory experience. They are also experimental, so Claude may not always incorporate imported memories successfully.